Tokens from Microsoft Entra ID can authenticate requests to Claude in Microsoft Foundry, and a developer working in a terminal can fetch one without writing application code. Doing so takes a tool that Foundry setup treats as an optional install, the Azure CLI. Once it is installed, this command gets the token:

```bash
az account get-access-token
```